# Reply to a teammate: "Verify says Connection failed on our old key"

Hi Tomas,

You reused an older Google Cloud KMS key as the customer-managed encryption key (CMEK) for Claude Models on Google Cloud (Anthropic managed). Following the Claude Platform steps was correct, since that product uses them for adding and attaching a key. In that flow, checking the key is its own click: **Verify**, beside the key in the **Encryption keys** list, answers **Connected** or **Connection failed**. If you remember a check that ran after **Add** and took up to 30 seconds, that was Claude Enterprise.

Look at the labels first. Reusing a key is allowed, but verification fails unless the key has `anthropic-org-<ORGANIZATION_UUID>` set to `true`, using our Anthropic organization ID in lowercase. The resource name you sent gives you everything else:

```text
projects/acme-infra/locations/us-east5/keyRings/shared-ring/cryptoKeys/data-key
```

So the command is:

```bash
gcloud kms keys update data-key \
  --project=acme-infra \
  --location=us-east5 \
  --keyring=shared-ring \
  --update-labels=anthropic-org-<ORGANIZATION_UUID>=true
```

Your existing labels stay in place. After labeling, continue with granting access: `anthropic-cmek-client-us@gcp-anthropic-cmek-clients.iam.gserviceaccount.com` needs `roles/cloudkms.cryptoKeyEncrypterDecrypter` and `roles/cloudkms.viewer` on the key itself. Then click **Verify** again.

You also asked about automation for our separate Claude Platform organization. There, adding and attaching a key can be scripted with the Admin API as an alternative to clicking through the Claude Console.

Hold off on attaching until you see **Connected**, because attaching can't be undone.

Ines